Artifacts in the new unified Claude experience (Chat and Cowork unified, Enterprise plans), including those Claude creates in conversations, don't follow the conversation's retention period. They follow the organization's periods for private and shared artifacts, or its period for all data. Artifacts published with a public link aren't deleted by these periods. Some artifacts, such as Research reports and artifacts in some older conversations, are deleted with their conversation instead.